`cargo add anthropic` was the install command for the Rust SDK, the client library for calling the Claude API from Rust. The SDK launched in public beta on December 16, 2026, and the command installed it from crates.io:

```bash
cargo add anthropic
```

The package came with a stability caveat. It had not reached version 1.0, and until it did, a minor release could include breaking changes. A small step up in the version number was therefore no promise that existing Rust code would keep working unchanged.